**How to log a resolved incident in the On-Call Kit's `lessons.md`**

In Anthropic's On-Call Kit (anthropics/oncall-kit), `templates/lessons.md` defines "the living incident log." By the time a new incident closes, the file already has content, because Phase 1 of oncall-setup, the guided setup, seeds it from the team's past incidents. The kit's CLAUDE.md rule 8 has Claude append after every incident without asking, and humans may prune at any time. Adding an incident entry takes these steps.

1. **Place it at the top.** Entries are ordered newest first, below the status banner.
2. **Write the heading** as `## {{date}} · {{one-line title}} · #{{failure-class-tag}} · {{INC-nnn or thread link}}`.
3. **What happened:** give one sentence that a fresh reader can follow. In the template's 2026-06-30 example, tests were silently skipped after a loader's read-mode flag flipped, and the executed-test count dropped with a green pipeline.
4. **Root cause:** state the mechanism and link evidence. In the example, dual-read mode surfaced 44 stale rules from a secondary store.
5. **Fix:** record what resolved it and who decided. The example reverted the flag with human approval, a teammate executed it, and the count recovered in ~20 min.
6. **Gotcha / rule:** write the reusable lesson, the reason the file exists according to the template. The example concludes that when CI is green but the executed-test set is shrinking, the team has a coverage incident and not a quiet day, since a pipeline can pass while skipping tests.
7. **Refresh the `Status:` line.** The template has Claude update this one-line banner with every append. It serves as the resume point, so any person or session can read the file's first five lines and know the current state.